`stream.controller.abort()` closes each event stream in the Claude Managed Agents (beta) reference custom tool loop for TypeScript, and a 1 second wait follows before the next attempt. Any failure of an open stream leads to a reconnect, since some runtimes raise their own error on a stream timeout. Errors while connecting are retried only for an `Anthropic.APIError` with 5xx, 408, 409, 429 or no status.

```typescript
while (true) {
  let stream;
  try {
    stream = await sessions.events.stream(session.id);
    try {
      for await (const event of stream) console.log(event.type);
    } catch (error) {
      console.log(`Stream failed, reconnecting: ${error}`);
    }
  } catch (error) {
    if (!(error instanceof Anthropic.APIError)) throw error;
    const status = error.status ?? 500;
    if (status < 500 && ![408, 409, 429].includes(status)) throw error;
  } finally {
    stream?.controller.abort();
  }
  await sleep(1000);
}
```